A heavily used skill can show no overage cost at all when its members stayed within their included seat allowances, because that usage is not billed. Where overage does occur, it is tied to skills request by request for Office Agent, Cowork and Claude Code, while for claude.ai chat it is approximated proportionally from the messages that invoked skills. Claude Enterprise organizations see this figure as `estimated_overage_spend` in the beta Claude API endpoint Get Skill Usage (`GET /v1/organizations/analytics/skills`, `read:analytics` scope). It should be read as an estimate and not used as a billed amount.